Priya has just taken over IT administration at a publishing house and inherited its Claude account. A friend at another company told her that Enterprise customers buy credits in advance, yet her own finance team receives monthly invoices. Both accounts can be accurate, because Claude Enterprise billing varies along two lines. One is whether the plan is self-serve or sales-assisted: self-serve plans buy usage upfront in credits, while sales-assisted plans are invoiced monthly in arrears. The other is whether the organization has the current single Enterprise seat or a legacy seat type, such as Chat, Chat + Claude Code, Standard or Premium. Priya needs both answers before any billing rule applies to her. If she can't tell which plan type she has, she can ask the person who set up the Enterprise account or contact the company's Anthropic account manager.